**Q: How much time did the agency Layer save with the Supermetrics Claude connector?**

Layer, a 25-person Norwegian agency and Supermetrics customer, cut client reports from 10 hours of manual spreadsheet work to 20 minutes, according to Anthropic's Supermetrics case study. Of those 20 minutes, 17 go into dropping the finished data into the client's Google Sheet. A second change concerned annual media plans, which had been too time-consuming to build thoroughly. They became standard practice at Layer because Claude pulls historical cross-channel results directly into the agency's templates.